**The first-match lookup that stops being enough after you add a tool**

A line like the one below picks out a single tool request from a Claude Messages API response in Python:

```python
tool_use = next(block for block in response.content if block.type == "tool_use")
```

Give the agent another tool and this line can leave work undone. When `claude-opus-5-6` has independent calls to make, its response might hold several requests, and `next(...)` returns only the earliest. These simultaneous requests are parallel tool calls, each represented by its own `tool_use` content block. Replace the lookup with an iteration over `response.content` that processes all of them.